Two to three months of a highly specialized engineer's time was the estimate for a manual port that the cloud security company Wiz finished in about 20 hours with Claude Code, as Anthropic's customer story reports. Half of those hours went to active development and half to testing. The result was 18,413 lines of Go. The starting point, a PDF library of more than 50,000 lines of Python with over two decades of development behind it, was pypdf.